Same accuracy, noticeably smaller bill: that was the outcome in Anthropic's research and knowledge-work runs when the middle thinking level replaced the higher one. Going one level lower still removed between a third and a half of the cost per task, for a few points of score. Less thinking also means quicker results. The dial involved is effort, set through `output_config.effort` on Claude API models that offer it, and the levels compared were `low`, `medium` and `high`. A sweep on the real workload confirms whether the pattern holds for a given model.